Box's work with Anthropic's Skills API produced a principle that Anthropic's Box case study states this way: use pre-built skills where the expertise is general and already trained in, and build your own where the knowledge is yours. Darryl Sladden, Staff Product Manager for AI at Box, said, "The trajectory of AI is really what we're betting on for this." His advice was to look at each capability both as it is now and as it will be in six months.